**Equipping the key creator for Claude CMEK**

Before assigning someone to produce a Google Cloud KMS key for customer-managed encryption keys (CMEK) in Claude, give them the Anthropic organization ID, which goes into the key's label, and make sure the Cloud KMS API is enabled. They also have to be able to make key rings, make keys, and edit the IAM policy on both. Those abilities come with `roles/cloudkms.admin` or a role equivalent to it.